A developer at a construction-software company is documenting who can erase what in the Amazon S3 bucket attached to her Claude workspace. She found a policy statement that blocks permanent deletes and wrote down that it covers the whole bucket.

Her note needs correcting. In customer-owned storage for Enterprise Frontier Safeguards (EFS, in beta), the `NobodyHardDeletesSlabVersions` statement denies `s3:DeleteObjectVersion` under `slab/`, and the bucket policy has nothing comparable for other prefixes. Some roles can therefore delete permanently:

| Role | Can permanently delete |
| --- | --- |
| Media-erasure role | Object versions under `media/` |
| Transcripts and review roles | Transcripts, Safety Cases, summaries and Safety Notices |

The transcripts and review roles have a limit worth recording: they can't permanently delete the team's responses. If her bucket uses `safeguards-data/`, these rules hold for the same prefixes under it, so her document should cover those paths too.